**`claude_code.plugin_installed` (Claude Code OpenTelemetry event)**

`claude_code.plugin_installed` is logged by Claude Code when a plugin finishes installing, for example after an install from the `/plugin` command. Two attributes describe the origin of the install. `marketplace.is_official` is `"true"` when the marketplace the plugin came from is an official Anthropic marketplace and `"false"` for any other. `install.trigger` is either `"cli"` or `"ui"`. The event is exported through OpenTelemetry's logs/events protocol along with the standard attributes, a timestamp and a sequence counter.